Reading `content[0]` of a Claude response needs another look after a move to beta `mcp-client-2026-09-15`, the MCP connector beta that pins a remote MCP server's tool list and is available on the Claude API and Claude Models on Google Cloud (Anthropic managed). Assistant messages under it contain additional blocks that such code must step over. Skipping them while reading does not mean deleting them: they stay in the assistant message that is sent back in subsequent requests. These are the `mcp_tool_listing` blocks.